A homework-feedback site emails teachers "Grading complete" whenever the agent stops. One teacher halted the agent halfway through a batch and received the completion email anyway.

The site was treating the stop reason as proof of success. In Claude Managed Agents (beta), a `session.status_idle` event means the agent has stopped and is waiting for input, and `stop_reason.type` gives the reason. A turn ended by a `user.interrupt` event reports `end_turn`, exactly the value that a turn reports when it completes on its own.

Since `end_turn` covers both cases, the value alone can't separate a finished batch from a halted one. The event stream carries another clue: the `user.interrupt` event appears there once the agent has applied it. The site can note that event and skip the email for the turn that it ended.